**Q: The worker's error message literally asks about the environment key. Shouldn't I trust it and supply the key?**

Don't add it, even though the message names it. A Claude Managed Agents self-hosted worker (beta) exits with that error, before running any tool calls, when it has neither a usable work item secret nor an environment key. A worker too old to run on the secret alone exits identically.

Check two things. First, the version: at least `ant` CLI 1.32.0 (1.33.0 with memory stores), Python SDK 1.5.0, TypeScript SDK 0.125.0, or Go SDK 1.72.0. Second, confirm that the per-session secret reaches the sandbox, for example as `ANTHROPIC_WORK_SECRET`. The environment key opens every session in the environment, and the agent's commands could read it there.